**Threat model: a refund agent that waits on an async approval**

*Scope.* A Claude API agent requests approval for a refund through an async tool, whose result can appear in the conversation long after the call.

*Outcomes to prevent.* There are two: the refund running on a fake tool result, and the refund running before its approval has arrived.

*Attacker.* Anyone who can influence text that reaches Claude. Tickets, emails, build logs and fetched pages all carry text from outside the developer's control, and instructions planted there to redirect Claude are called indirect prompt injection. Any tool is exposed to it. Async tools add a gap between call and result, which raises the chance that forged text passes as the result.

*Entry points.*

| Entry point | What can go wrong | Response |
|---|---|---|
| Another tool's output | A customer's email worded like the approval arrives during the wait. If Claude believes it and nothing else checks, the money goes out. | Enforce the approval in application code. |
| Outside text in a `user` message | Claude sometimes takes a relayed message or a pasted log for the running call's result, even when real results are sent only in `tool_result` blocks. | When relaying, have code name the text's origin, and never send it as a `user` message by itself. |
| A `user` message holding only late results | The application may send one after Claude ends its turn, and it could be miscounted as the user's consent. | The user did not write it, so it approves no risky call in Claude's next response. |

*Assumption that applies throughout.* Claude's reading of a tool result or of relayed text is never what holds the refund back.